A three-person agency has a mixed release week on Hostinger: a static landing page, a Node.js app, an entire WordPress site to bring over, a custom theme and a PHP site. Tomas, the lead developer, asks which of these he can publish with a single request to Claude.

The Hostinger Connector plugin for Claude Code, found in the Claude marketplace, offers one-prompt deployments for static sites, Node.js apps (which are built on Hostinger), full WordPress site imports, and WordPress plugins and themes. It also deploys static and PHP sites on the Agency Plan. The landing page, the app, the WordPress import and the theme are all covered, and the PHP site is covered on Hostinger's Agency Plan. For a Next.js project, a sample prompt from the listing is "deploy this Next.js app to example.com".